**Decision guide: does a project need the Claude Code Migration Kit?**

The Claude Code Migration Kit (GitHub repository anthropics/code-migration-kit-with-claude-code) is a starter kit of prompts, templates and scripts for running large-scale language migrations with Claude Code. Four questions help settle whether it fits a project.

**1. Is the move from JavaScript to TypeScript?** If so, the kit is mostly unnecessary. Its README calls JavaScript→TypeScript the most common migration by volume, and gives the reason it needs so little machinery: TypeScript is a superset of JavaScript, so a team can adopt it incrementally, file by file, without a parallel codebase.

**2. Is the move total?** The kit is intended for the case where every file must cross to the new language and the old language ends up deleted. A yes here means the project is the kind the kit was built for.

**3. Can the schedule absorb the token volume?** The README warns that a production-scale port can consume billions of input tokens inside two weeks. Rate limits do not block the method: "The process works at any rate limit — the calendar doesn't." A team on standard API limits should expect to perform the same steps across a longer wall clock.

**4. Is there a budget someone can check?** The README asks for a visible multiplication, units of work × per-unit estimate, and "never a vibes number". Both factors should be written out, not only the total.

For a repository-specific answer, paste `prompts/00-feasibility.md` into Claude Code in the target repo with its placeholders filled. It produces a read-only report that ends in a verdict.